# Briefing for product leads: what a Claude Platform user profile tells Anthropic

A business that serves its own end customers through the Claude API can register each of them as a user profile and send that profile's ID with every request made for them.

**Why a business would do it.** The ID lets Anthropic separate one end customer's traffic from the business's own usage and from other end customers' traffic. A safety enforcement action, such as a restriction or a ban, can then fall on that single user profile instead of the entire organization.

**How much must be disclosed.** No identifying information about the end customer is needed to create or use a user profile. The options are these:

| Detail | How it is handled |
| --- | --- |
| A name you choose to send | `name`, holding the real-world name, or a company's legal name if known |
| A name you can't share | Omit `name` and send `external_user_details.name_hash` |
| An email address | `external_user_details.email_hash`, as no field exists for the address itself |
| Protected health information (PHI) | Never included, because the user profiles API isn't a HIPAA-eligible service |

**What the hashes are for.** Your engineers choose the hash function and compute the values themselves. The hashes let Anthropic see which of your user profiles share a name or an email address. Two values match only when they were computed the same way, so the team needs one function for all user profiles and one rule for case and whitespace. If one service lowercases `Dana@example.com` before hashing and another doesn't, the same address produces hashes that don't match.